An `evaluated_permission` of `ask` can appear on `agent.tool_use` and `agent.mcp_tool_use`, the Claude Managed Agents (beta) events for built-in and MCP tool calls. It shows up when the agent's tools ask for confirmation, and the client then needs a branch that answers each such event. The branch has to make a real decision. If it allows every call, tools under the `always_ask` permission policy end up behaving as though they were under `always_allow`.